**How to find your way into the Zoom Probe SDK**

These steps follow the links collected in the Probe SDK reference map, a file in the probe-sdk skill of the partner-built Zoom plugin for Claude (GitHub repository anthropics/knowledge-work-plugins). The plugin helps developers plan, build and debug Zoom integrations.

1. Read the product docs at https://developers.zoom.us/docs/probe-sdk/. This is the first of three links that the map files under canonical documentation.
2. Move on to the get-started guide, which sits one level down at https://developers.zoom.us/docs/probe-sdk/get-started/.
3. Locate the package. The Zoom Probe SDK ships on npm under the scoped name `@zoom/probesdk`, and its package page is https://www.npmjs.com/package/@zoom/probesdk.
4. Open the sample code, which lives on GitHub in zoom/probesdk-web (https://github.com/zoom/probesdk-web). Note that the repository name carries a `-web` suffix that the npm package name lacks.
5. Learn the two core classes that the map names, `Prober` and `Reporter`. The map gives only their names, so look them up in the API reference, the third canonical link. It is hosted on a different domain from the product docs: https://marketplacefront.zoom.us/sdk/probe/index.html.
6. Check the changelog at https://developers.zoom.us/changelog/probe-sdk/. The map lists it alongside the npm package and the sample repository rather than among the three canonical documentation links.